**`predefined_agents` entries can only narrow web access**

An agent in `predefined_agents`, the list inside `subagents` for a Claude Managed Agents (beta) multiagent session, can narrow what `web_search` or `web_fetch` reaches but never widen it. Take a session's agent whose `allowed_domains` holds `example.com`. A listed agent with `blocked_domains` of `forum.example.com` keeps that allow list and loses the forum host within it. A listed agent with its own `allowed_domains` of `docs.example.com` and `example.org` reaches only hosts covered by both lists, so it gets `docs.example.com` and not `example.org`.